**Is a GitHub repo configured on the agent, the environment, or the session in Claude Managed Agents? And which fields describe it?**

It belongs to the session. A repository is a session resource, meaning an entry in the `resources` array that you pass to `client.beta.sessions.create` (a beta call in the Ruby SDK). The entry has four fields:

```ruby
{
  type: "github_repository",
  url: "https://github.com/org/repo",
  mount_path: "/workspace/repo",
  authorization_token: "ghp_your_github_token"
}
```

Setting `type` to `"github_repository"` marks what kind of resource this is. The `url` points at the repository, `mount_path` says where it is mounted in the session, and `authorization_token` is a GitHub token, such as one that starts with `ghp_`. Uploaded files use the same array, with `type: "file"`.